**`developer` could set session metadata from release 0.20.0**

The `developer` role gained the ability, in version 0.20.0 of self-hosted Claude Managed Agents, to set session metadata and so pose as someone else. This matters when a service trusts session metadata in headers or agent tokens, and in that case only trusted people should keep the role. Deployments with their own authorization service have further work: update its rules and your settings, or the server doesn't start, or the rules allow more than you intend.